A video transcoding job that a developer exposes to Claude as a user-defined tool may be slow to finish. The Claude API does not force the application to hold its reply until the job is done. It can return a `tool_result` block for the call before completion and deliver the output afterward, provided it changes the canonical `while` loop keyed on `stop_reason`. This optional approach is called async tools.